When an AI output surprises you, there is an alternative to simply trying again. Identify whether Next Token Prediction, Knowledge, Working Memory or Steerability is involved, locate where the task landed between capability and limitation, and choose a fix aimed at that cause. Placing tasks on each continuum is also a way to practice calibrated trust. This diagnostic, and its connection to the 4D Framework of Delegation, Description, Discernment and Diligence, comes from the Claude Academy course "AI capabilities and limitations".